**Troubleshooting: a long Claude Haiku 5.5 conversation became more expensive**

*Symptom.* An agent on the Claude API uses Claude Haiku 5.5, prompt caching and the bash tool. Late in a session, requests are billed at higher prices, although most of each prompt is a cache hit.

*Cause.* Claude Haiku 5.5 has two sets of prices, and the higher set applies to any request with a prompt over 100,000 tokens. Cache reads and cache writes are part of that count, along with every other input token. Suppose a request reads 95,000 tokens from the cache and adds 10,000 uncached tokens. Its prompt length is 105,000 tokens, so it pays the higher prices despite the cache hit.

*Why the prompt grew.* Tool use adds tokens in three places: the `tools` parameter (tool names, descriptions and schemas), `tool_use` content blocks in requests and responses, and `tool_result` content blocks in requests. With the bash tool, command output on stdout and stderr, error messages and large file contents all consume tokens.

*What does not change.* Claude Haiku 5.5 prices every request separately. The requests made earlier in the session retain their original prices, and crossing the threshold does not reprice them.

*Options.* Keep each prompt at or under 100,000 tokens, for example by limiting how much command output returns to the model. Alternatively, use a model without a length tier. Other Claude 4.6 and later models, and Claude Mythos Preview, offer the full 1M token context window at standard pricing, and their caching and batch discounts stay at standard rates throughout it.